A quality manager leaves too many meetings unsure which items needed her sign-off and which only needed looking into. "Today's actions", a part of the morning page from the `daily-production-report` skill in Claude for Manufacturing, separates them.

It has one row per exception that needs someone, giving the issue, its impact (on a commitment where traceable), the next step, the owner role and a type. A decision is genuinely waiting on an approval, such as a reschedule move for the scheduler. An investigation is something to find out first, such as an unknown work order or an uncoded stop. An observation needs no action today.

The owner role is the one named in the data, otherwise *"suggested: <role>"*, and never a person's name the data does not hold. With nothing waiting, the report says *"No decisions waiting today."*